The owner of a hardware store opens a list of stock to reorder at seven in the morning. He wants to read quantities quickly and has no use for a large banner or a slogan above them. Anthropic's small-business plugin designs its pages with someone like him in mind.

The plugin's artifact style guide, `small-business/shared/artifact-style.md`, treats the HTML pages its skills build as back-office tools for a small business owner. Its examples are a call sheet, a cash snapshot and a reorder list. The guide says that decoration is not the point and that "Polished and legible beats flashy." It rules out hero banners, marketing gradients and giant mission statements. It sums up the intended look in one phrase: "A ledger, not a landing page."